**Design note: a model settings screen driven by the Claude API's beta List Models endpoint**

**Goal.** The screen lets a user pick a primary model, a fallback model and an effort level. Its options come from `GET /v1/models`, which reports the models available for use in the API, and are not hard-coded.

**Ordering.** The endpoint lists more recently released models first. The dropdown keeps that order, so newer releases appear at the top without extra sorting.

**Loading.** A request without `limit` returns up to 20 items per page. The loader sets `limit` to 1000, the top of the permitted range of 1 to 1000, and still handles further pages. It passes a model ID as `after_id` to fetch the page that directly follows it. The counterpart `before_id`, which fetches the page directly preceding an ID, is unnecessary because the loader only moves forward.

**Fallback control.** On the Messages API, the `fallbacks` parameter names fallback models in `fallbacks[i].model`. Once a primary is chosen, the control offers only the IDs in that model's `allowed_fallback_models`. An empty list signals that `fallbacks` is not supported with this model as primary, so the control is hidden. The field may also be `null`, in which case there is no list to offer.

**Effort control.** `capabilities.effort.supported` says whether the model supports effort (reasoning_effort) at all. The individual levels `low`, `medium`, `high`, `xhigh` and `max` each have an entry with a `supported` boolean, and the control shows those that are true. The `xhigh` entry can be `null`, so the code tests for that before reading its boolean.